**Q: Several agents for every single file sounds heavy. How does the Claude Code Migration Kit defend that, and has anyone tried skipping the review?**

A: The kit's translation kickoff prompt, `prompts/04-translation-kickoff.md`, says that four agents per file is "the multiplier and the product." It offers two pieces of evidence from its own history. According to the kit, Run 1's catches came from adversarial review at the map, inventory and bakeoff stages. The kit also reports that one run did skip the per-file review pass, in which reviewers assume that each translation is wrong. That run hit, in the compile step, the exact failure class that the pass exists to catch. The prompt points to RUN-NOTES, Run 1 deviations, for the record.